**Q: Got a fuller example of an Anthropic Managed Agents agent in Terraform? I keep guessing at how the nested parts are written.**

The Anthropic Terraform provider's documentation for the `anthropic_beta_agent` resource gives this example:

```terraform
resource "anthropic_beta_agent" "example_beta_agent" {
  model = {
    id     = "claude-opus-5-5"
    effort = { high = {} }
    speed  = "standard"
  }
  name        = "My First Agent"
  description = "A general-purpose starter agent."
  metadata    = { foo = "bar" }
  multiagent  = { multiagent_20261001 = { workflows = { enabled = {} } } }
  system      = "You are a general-purpose agent that can research, write code, run commands, and use connected tools to complete the user's task end to end."
  tools       = [{ agent_toolset_20260401 = {} }]
}
```

Its `model` object picks `claude-opus-5-5` with `effort = { high = {} }` and `speed = "standard"`. The `tools` list holds a single entry, `agent_toolset_20260401 = {}`. Multiagent orchestration is set through `multiagent_20261001`, which nests `workflows = { enabled = {} }`. Several of these choices are written as a key with an empty object rather than as a string.